Which Bedrock endpoint should a laundromat chain's text-message helper call? Its developer wants Claude Sonnet 5.6 for routine replies and Claude Opus 5.6 for tricky refund disputes, and he has drafted the integration around Mantle.

The draft needs to change. On Amazon Bedrock, Claude Opus 5.6 and Claude Sonnet 5.6 are on the `bedrock-runtime` endpoint only, unless Anthropic's docs add Mantle for them. Claude Fable 5.2 and Claude Mythos 5.2 are likewise served on `bedrock-runtime` only.

He should point both models at `bedrock-runtime` and read that endpoint's page, which lists the features it lacks. One known gap affects caching: top-level `cache_control` returns a 400 on `bedrock-runtime`, so a long refund policy that he wants cached needs explicit breakpoints. If Mantle matters to him, he can recheck Anthropic's docs to see whether it has been added for these models.